**Q: I only need my own Zoom recordings and their transcripts. My understanding is that getting a transcript falls under plain `recording:read`. Is that so?**

Yes, Get a meeting transcript is one of its associated APIs. The classic OAuth scope `recording:read` is described as "View your recordings", and the Zoom plugin's `classic-scopes.md` reference (in Anthropic's `knowledge-work-plugins` repository) lists seven APIs for it:

- Get a meeting transcript
- Get meeting recordings
- List all recordings
- Get meeting recording settings
- Get registration questions
- List recording registrants
- Get a meeting's archived files